**Is "Outbound web identity federation is disabled" a bug in my request?**

*First day with Claude Platform on AWS. I've changed the model, the prompt, and the payload, and the response is always "Outbound web identity federation is disabled for your account". What am I sending wrong?*

Nothing in the request body needs to change. When every request to Claude Platform on AWS returns that message, outbound web identity federation is turned off for the AWS account you're using. Turn it on with this command:

```bash
aws iam enable-outbound-web-identity-federation
```

You run it once for each AWS account. If you call Claude Platform on AWS from several accounts, such as separate development and production accounts, run the command in any other account that returns the same message.